To join a Zoom meeting "on behalf of" a user, a Meeting SDK bot obtains that user's OBF token, and it also fetches the meeting's number, password and start time. Both come from the Zoom REST API before any join attempt. In the automatic join-and-recording flow, a ZAK token is allowed as an alternative to the OBF token. The Meeting SDK Bot (Linux) guide, part of the Zoom plugin for Claude, calls this first step the pre-join stage.